**Rust SDK: tool calls go through the manual loop**

The Rust SDK for Claude has no tool runner, the beta helper that other Anthropic SDKs provide for executing tools and continuing the conversation automatically. A Rust application uses the manual loop in its place. In that approach, the application's own code handles Claude's tool calls, the tool results and the management of the conversation.